No shared API key is involved when Claude works in a WorkOS workspace on someone's behalf. Claude instead takes on that person's own WorkOS identity, carries their permissions, and operates only within a single environment. The authentication method behind this is OAuth 2.0, as used by the official WorkOS connector available in the Claude marketplace.